The synthetic eval of clinical-note-extract, a skill in Anthropic's experimental Claude for Healthcare plugin, found nine traps (tested error types) with full marks both with and without the skill's rules: causal_inversion, hypothetical, historical, uncitable, required_fabrication, identifier_fabrication, partial_date, unit_confusion and redaction. From this the README concludes that "the bare model already won't fabricate identifiers, dates, or required fields." The README does not name the model version tested, and the results come from a single run with small N.